A graduate student is about to trust a computational filter to pick protein designs, and her advisor asks whether it ever waves through proteins that have no business sticking to the target. For Binder Gauntlet, in Anthropic's life-sciences GitHub repository, `binder-gauntlet/backtests.md` has the answer for PD-L1. Its screen runs three structure predictors (ESMFold2 fast, ESMFold2 full with the target's alignment, and Protenix with the alignment) and averages their interface confidence, ipSAE, into an "all three" score. All thirteen negatives, meaning eleven presumed non-binders plus two negative anchors (shuffled PD-1 and barstar), stayed below 0.25 on that mean. None reached 0.5 on any seed of any program. The highest were Top7 at 0.24, the anti-EGFR adnectin at 0.22, the anti-HER2 DARPin at 0.16 and brolucizumab at 0.15. She should tell her advisor that these negatives were presumed, not assayed.